Finding what a domain offers and learning how to connect to a particular Model Context Protocol (MCP) server are separate jobs in SEP-2127 (created 2026-01-21). The MCP-specific identity and connection details a client needs to begin MCP operations belong in an MCP Server Card. Domain-level discovery falls to a decentralized, protocol-agnostic mechanism for identifying AI artifacts, whose entries can embed such a card or link to it: the AI Catalog.